**I assumed /update in the Claude Cowork Productivity plugin refreshes the plugin to a newer version. Is that right?**

No, the name refers to updating the record of your day. `/update` is a skill in the Productivity plugin that writes your end-of-day wrap. It logs what landed, notes what slipped, and queues tomorrow's opener, meaning the item or items the next day should begin with. In the "Daily bookends" workflow for Claude Cowork, you run it in the evening as the counterpart to `/start`, the skill that reads your calendar, inbox and channels and writes the one-page morning briefing. The wrap from `/update` then feeds the next morning's briefing.